**Limiting which OAuth tokens the MCP Inspector saves**

By default the MCP Inspector persists all of the OAuth tokens it acquires. To stop saving refresh tokens, or to save no tokens and authorize again on each run, set the environment variable `MCP_INSPECTOR_PERSIST_TOKENS` to `access` or `none` respectively. The default behavior corresponds to `all`. OAuth client secrets fall outside this setting and are persisted even under `none`. The variable works the same for the web, CLI and TUI clients and for `mcpdo`.